`resources` is an optional array on Claude Managed Agents session creation. It lists files, GitHub repos or memory stores, and these are attached at startup to the container, the isolated compute instance where the agent's tools execute. Memory stores carry a timing restriction: they are session-create-only, so `resources.add()` cannot attach one to a session that already exists. A session that needs a memory store must list it in the create request.